**I accept Linked Billing Terms on behalf of** is the checkbox a developer selects for their organization when creating a Linked billing (beta) OAuth app in the Claude Console. It accepts the Linked Billing Beta Terms, and **Continue** comes next. The dialog then asks for client authentication and shows an **API authentication** screen. Each offers **Skip for now**, and skipping both still creates the app. Until those settings are completed, the app's page carries a warning about what to set up next.